**Q: I'm calling `client.messages.create` in Python and want to add a remote MCP server. What should the smallest correct request look like?**

A: Move the call to the beta namespace first, because the MCP connector in Claude's Messages API is a beta feature. It needs `client.beta.messages.create` and the flag `mcp-client-2025-11-20`. This is a minimal version for Claude Opus 5.6 in the Python SDK:

```python
client.beta.messages.create(
    model="claude-opus-5-6", max_tokens=1024,
    betas=["mcp-client-2025-11-20"],
    mcp_servers=[{"type": "url", "url": "https://example/sse", "name": "example-mcp"}],
    tools=[{"type": "mcp_toolset", "mcp_server_name": "example-mcp"}],
    messages=[...],
)
```

Substitute your own server URL and messages. The string `example-mcp` appears twice on purpose: `mcp_servers` defines the connection under that name, and the `mcp_toolset` entry in `tools` refers back to it. Both parameters are required together.